**Scopes are right, Bundle ID is right, repo is in a connected GitHub org. What else could block a Claude Tag API update to a Bundle's repositories?**

Two restrictions are worth checking, one about your organization and one about the Bundle.

First, organizations with restricted changes can't add repositories, and these include organizations that store data outside the US. Replacing an `owner/*` entry such as `acme-labs/*` with individual repositories counts as adding them, so it's blocked as well.

Second, the API can't change some Claude Tag Bundles. Those change only in claude.ai, so edit them there.

Confirm as well that Claude's GitHub App reaches the repository, since its installation determines what it reaches, and that the write access and read-only lists don't overlap. The Claude Tag API is in beta and available to Claude Enterprise organizations only.